A grant writer for a Maryland food cooperative spends days moving among agency websites and foundation pages, unsure whether she has missed a program. Find Funding, one part of Maryland Community Compass, gathers that scattered material. Maryland Community Compass is the State of Maryland's free neighborhood development platform, available to add to Claude, and Find Funding aggregates thousands of programs from more than 100 sources. The programs are federal, state, and philanthropic, and they span four kinds of help: grants, loans, tax credits, and technical assistance. The platform's Claude marketplace listing describes the collection as one of the most comprehensive databases of public and private funding in Maryland. For the grant writer, that means loans, tax credits, and technical assistance sit in the same database as the grants she usually looks for.